**Q: Can someone show the Python code for grabbing a file checkpoint and rewinding to it afterwards?**

With the Python Claude Agent SDK, take the checkpoint from the first `UserMessage` that has a UUID and the session ID from the `ResultMessage`. To rewind later, resume with an empty prompt and checkpointing enabled again, and call `rewind_files()` inside the `receive_response()` loop.

```python
from claude_agent_sdk import (
    ClaudeSDKClient,
    ClaudeAgentOptions,
    UserMessage,
    ResultMessage,
)


async def main():
    options = ClaudeAgentOptions(
        enable_file_checkpointing=True,
        permission_mode="acceptEdits",
        extra_args={"replay-user-messages": None},
    )
    checkpoint_id = None
    session_id = None

    async with ClaudeSDKClient(options) as client:
        await client.query("Refactor the authentication module")
        async for message in client.receive_response():
            if isinstance(message, UserMessage) and message.uuid and not checkpoint_id:
                checkpoint_id = message.uuid
            if isinstance(message, ResultMessage) and not session_id:
                session_id = message.session_id

    if checkpoint_id and session_id:
        async with ClaudeSDKClient(
            ClaudeAgentOptions(enable_file_checkpointing=True, resume=session_id)
        ) as client:
            await client.query("")
            async for message in client.receive_response():
                await client.rewind_files(checkpoint_id)
                break
```

The `break` exits the loop once the rewind call has been made.